**A conversation about adding tools partway through a session**

Priya was porting an agent from the Claude API to Google Cloud Vertex AI and asked Tomas to look over the plan. The agent gains new tools as a task unfolds, and it relies on preserved thinking, which keeps earlier thinking blocks valid only while the conversation before them is unchanged.

"Today we define each new tool inside a message with the `inline-tools-2026-09-15` beta," she said. "The addition is append-only, so earlier thinking survives. I assumed it carries over."

Tomas shook his head. "That beta is documented for four platforms: the Claude API, Claude Platform on AWS, Microsoft Foundry and Claude Models on Google Cloud (Anthropic managed). The last one is listed separately from Vertex AI, and Vertex AI is absent from the list."

"What does Vertex AI have?"

"By-reference tool changes, under the `mid-conversation-tool-changes-2026-07-01` beta. Those are documented for the same four platforms, plus Vertex AI and Claude in Amazon Bedrock, the `bedrock-mantle` one."

Priya then raised the tools that arrive through the MCP connector. Their list had changed between requests in production on Claude Fable 5.1 with no breaks.

"That matches how Claude Fable 5.1 blocks behave, and Claude Opus 5.5 blocks too," Tomas said. "For them a changing MCP tool list is not an edit. For Claude Fable 5.2 thinking blocks it is one, so your clean record would not predict an upgrade."

"So we ignore it until we upgrade?"

"I would act now. The guidance covers any model with preserved thinking: test the integration, or pin the MCP server's tool list where pinning is supported. The MCP connector docs describe it under 'Pin an MCP server's tool list'."